**Q: I never set `show_full_output` on the Claude Code Base Action, so I figure the full JSON can't end up in my workflow logs. Safe assumption?**

It is not. In the Claude Code Base Action (`anthropics/claude-code-base-action@beta`), the `show_full_output` input shows the full JSON output, and the action's README warns that it may expose secrets. The input does default to `'false'`. However, it is automatically enabled when GitHub Actions debug mode is active. A run with debug mode active therefore shows the full JSON output even when your workflow file never mentions `show_full_output`, and the same warning about secrets applies to that run.